Tom maintains a small Claude Code plugin for the design studio where he handles IT. The designers' computers have neither git nor npm, so he has been walking from desk to desk copying a folder off a USB stick.

The `archive` plugin source removes that chore. A plugin source tells Claude Code where a plugin comes from, and version 2.1.224 (August 7, 2026) added `archive` as a new kind. It installs a plugin from a zip file fetched over HTTPS, with no need for git or npm. It also offered optional SHA-256 pinning, which ties the install to a particular hash.

Tom can zip the plugin, host the file at an HTTPS address, use `archive` as its source, and add the SHA-256 pin if he wants one. The designers need Claude Code 2.1.224 or later.